A supported interactive connector, one that shows a live app in Claude, can be opened from Claude's navigation without asking Claude first, if the library appears in the sidebar. Open the library, select "Artifacts" if there are tabs, and select the connector's tile. If it has no tile, click "New" in the top right, then "More templates" or "More," and select the connector. With it open full page, work in it directly or ask Claude about it in the box at the bottom. This is rolling out on the web and in Claude Desktop to accounts with the new Claude experience, and isn't on Claude Mobile yet.